**Keeping real bugs from being silently dropped in code review**

When a missed bug is worse than a finding that gets discarded later, the review prompt should say so. For Claude Sonnet 5, the recommended language makes four points. Uncertain and low-severity issues are to be reported. Filtering by importance or confidence belongs to a separate verification step. The goal is coverage. Each finding carries a confidence level and an estimated severity, so that a downstream filter can rank it. This is the coverage prompt that opens with the words "Report every issue you find."